**`inferenceBedrockProfile` and Code sessions over SSH**

`inferenceBedrockProfile` also governs remote sign-in in Claude Desktop on 3P, the app's third-party inference deployment. When it is set, Code sessions over SSH to a Linux or macOS host sign in with that host's AWS profile of the same name, so each user needs the profile on each host. Give the profile inference access only, because Claude's `aws` commands on the host use it too. If `claudeCodeProcessWrapperEnabled` is on, a host's launcher leads. The Bedrock Mantle provider ignores `inferenceBedrockProfile`.